**Briefing: CodeRabbit for Claude Code, in Questions and Answers**

*What is it?*
The Claude marketplace lists CodeRabbit as a plugin offering "AI-powered code review in Claude Code, powered by CodeRabbit". The review happens directly inside Claude Code.

*What does the listing claim it adds?*
The listing says that the plugin provides external validation and offers a different perspective on the code. It credits a specialized AI architecture along with 40+ integrated static analyzers, which are tools that check code without executing it.

*Which problems is it said to catch?*
Four kinds are named in the listing: bugs, security vulnerabilities, logic errors and edge cases.

*How are the results arranged?*
A CodeRabbit review is sorted by severity level. Security issues and bugs appear as Critical findings, code improvements appear as Suggestions, and code strengths appear as Positive feedback.

*What does it cost?*
The CodeRabbit plugin is free to use.

*Where does it work?*
It works within any Git repository.

*Is anything required first?*
Yes. A user has to install the CodeRabbit CLI, the command-line interface, and authenticate it before using the plugin. Installing the Claude Code plugin alone does not meet that prerequisite.